Imagine a support chat where turn two was answered by a fallback model, and turns three and four still start at the first model. The cause is that nothing recorded which model answered. With Claude Platform's client-side fallback (beta SDK middleware that retries refusals on the models you list), that record lives in the state object, and the fix is to send the same state object with every request of the conversation.